The security guidelines in the Video SDK authorization reference of the partner-built Zoom plugin for Claude pair three practices with three mistakes. JWT signatures should be generated server-side, and the SDK Secret should not be exposed in client code. Expiry times should be short, and long-lived tokens should not be used. The user should be validated before a signature is generated, and unauthenticated users should not receive one.